# Briefing for skill authors: what gets written, and what does not

This briefing covers guidance from skill-creator, a skill in the financial-analysis plugin of Anthropic's financial-services GitHub repository that explains how to build skills for Claude.

**Where the writing happens.** SKILL.md, the required instruction file, is written in step 4 of six. Before it come understanding concrete examples, planning scripts, references and assets, and running init_skill.py. After it come running package_skill.py and iterating on real usage. The order is fixed, and skipping a step needs a clear reason why it is not applicable.

**Linking out to advanced features.** The pattern named "High-level guide with references" gives a quick start and then a list of links. The guide's PDF-processing example includes this list:

```markdown
- **Form filling**: See [FORMS.md](FORMS.md) for complete guide
- **API reference**: See [REFERENCE.md](REFERENCE.md) for all methods
- **Examples**: See [EXAMPLES.md](EXAMPLES.md) for common patterns
```

According to the guide, Claude loads these three files only when they are needed.

**Linking out on a condition.** The pattern named "Conditional details" shows basic content and links to advanced content. Its DOCX-processing example reads in part:

```markdown
For simple edits, modify the XML directly.

**For tracked changes**: See [REDLINING.md](REDLINING.md)
**For OOXML details**: See [OOXML.md](OOXML.md)
```

REDLINING.md and OOXML.md are read only when the user needs those features.

**Files to leave unwritten.** The extra Markdown files above support the task itself. README.md, INSTALLATION_GUIDE.md, QUICK_REFERENCE.md, CHANGELOG.md and similar auxiliary files are excluded, because a skill should carry only what an AI agent needs to do the job. Accounts of the creation process, setup and testing procedures and user-facing documentation fall outside that, and the guide says such files add clutter and confusion.